Priya, a backend developer, spends her day in Claude Code, while her team tracks tickets in Jira and keeps its documentation in Confluence. She wants to reach that material from the tool she codes in, so she looks for something that links the two.

The Claude marketplace lists a plugin named Atlassian MCP for this purpose. It connects Claude Code to Atlassian Cloud products, including Jira, Confluence and Compass. The listing describes it as a way to integrate a development workflow with Atlassian's collaboration tools. Priya's team uses the Cloud versions of Jira and Confluence, which are the products the plugin connects to. After she connects her Atlassian Cloud account, she can search and create issues and access documentation through natural language commands.